**Converse or InvokeModel? Our Bedrock app has to inject new system instructions into a running Claude conversation.**

Rule out Converse, because Amazon Bedrock's Converse API accepts no mid-conversation system messages on any model. InvokeModel does accept them, though on a shorter model list than other platforms offer: ARN-versioned models are excluded, and so are the older Claude Mythos models. Check that the model you call falls outside those two groups, and note that Claude Sonnet 5 doesn't support the feature on any platform.

The feature itself is generally available rather than beta on the Claude API, Claude Platform on AWS, Amazon Bedrock, Google Cloud Vertex AI and Microsoft Foundry. The Converse and InvokeModel restrictions are specific to Bedrock.